A shared Claude Code session, whether cloud or Remote Control, shows recipients the conversation so far together with Claude's tool calls and their results. That includes the user's prompts, images the user added, the names of attached files, and Claude's replies and thinking. It also includes the contents of files that Claude read, wrote or edited, and commands run by the user or by Claude, along with their output. Keys or tokens that appear in a message, a file or command output are readable as well.